**Which organization's limit a plugin read uses**

Spreading plugin requests over several keys in one Claude Enterprise organization does not raise throughput, because every key draws on the same count. That count stands apart from the limits on the organization's other Admin API calls. For a read that includes `organization_id`, the key decides whose limit is used: the organization where the key was created, or the parent organization when the key has none of its own. The Plugins API counts its rate limits this way.